# Choosing between `${VAR}` and `${file:/path}` for Claude apps gateway secrets

Two of the required sections in the Claude apps gateway's `gateway.yaml` deal with sensitive material by nature. The `session` section sets the secret and lifetime of the bearer tokens that the gateway mints, and the `store` section configures the PostgreSQL database that holds device grants and rate-limit counters. Values such as `jwt_secret`, `postgres_url` and `client_secret` should never appear in the file as literal text. The gateway offers two reference forms, and it resolves both at boot.

| How the secret arrives | Form to use |
| - | - |
| Container environment variable | `${VAR}` |
| AWS Secrets Manager through env injection | `${VAR}` |
| Kubernetes Secret volume mount | `${file:/path}` |
| Vault Agent | `${file:/path}` |
| SOPS | `${file:/path}` |

**Pick `${VAR}` when the platform injects environment variables.** The reference resolves to the variable named `VAR`. If that variable is undefined, the gateway fails to boot.

**Pick `${file:/path}` when the secret lands on disk.** The path is absolute, and the reference resolves to the file's contents, trimmed. One restriction applies to this form and not to `${VAR}`: the reference has to make up the whole value of the field, because the gateway doesn't expand it in the middle of a longer string.

That restriction decides where a file-based database password goes. It can't be spliced into `postgres_url`, so it belongs in `store.password`:

```yaml
oidc:
  client_secret: ${OIDC_CLIENT_SECRET}
store:
  password: ${file:/run/secrets/pg-password}
```

This excerpt shows only the two secret fields and omits the rest of both sections.